**A coworker told me the Elixir plugin for Claude Code runs on the same engine that VS Code and Neovim use for Elixir. Is that true?**

Your coworker has it right. The Elixir LS plugin for Claude Code is built on ElixirLS, and ElixirLS is the same language server used by popular editors such as VS Code and Neovim. A language server is the background program that supplies things like diagnostics and code navigation for a programming language. The plugin, listed in the Claude marketplace as `elixir-ls-lsp`, connects that existing server to Claude Code so that Claude can draw on its analysis of Elixir projects.